Before each episode, a history podcast's producer runs a script that searches the topic and scrapes every link on the results page. Most of the scraped pages turn out to be off topic.

The cite-then-fetch pattern on Claude Platform avoids fetching everything upfront. It pairs two Anthropic-provided tools: web search, which surfaces candidate URLs, and web fetch, which retrieves full page content. Claude runs a search, inspects the snippets, picks the two or three results that actually look relevant and fetches only those.

The producer declares both tools in the `tools` array of the Claude API request:

```json
{
  "tools": [
    { "type": "web_search_20260209", "name": "web_search" },
    { "type": "web_fetch_20260209", "name": "web_fetch" }
  ]
}
```